Keeping one legal matter's files separate from another's is handled by a rule: Claude must never read a different matter's files unless `Cross-matter context` is `on`. With matter workspaces enabled, Claude is told to load the active matter's `matter.md` and save outputs under `~/.claude/plugins/config/claude-for-legal/employment-legal/matters/<matter-slug>/`. Where no matter is active, it should ask the user to say `practice-level` or run `/employment-legal:matter-workspace switch <slug>`. In-house users by default have `Enabled` set to `✗` under `## Matter workspaces` in the practice-level CLAUDE.md, so practice-level context alone is used. These instructions come from `policy-drafting`, a skill in the employment-legal plugin of Anthropic's anthropics/claude-for-legal repository.